Noah staffs the help desk at a HIPAA-ready organization that moved Claude Desktop from a cloud provider to Claude Enterprise. A colleague reports that what Claude learned inside her migrated project isn't in her Claude account, and she has flipped her memory setting off and on several times trying to trigger it.

The setting makes no difference there. In other organizations with memory migration and **Chat and Cowork unified** on, a migrated project's memory goes to the user's Claude account with the project when the memory setting is on, or can follow through a later upload that Anthropic turns on. A HIPAA-ready organization is the exception: a migrated project's memory doesn't go to the user's Claude account, whether the memory setting is on or off. Noah can close the ticket as expected behavior.